To block, confirm, or annotate a change of model in Claude Code, a developer can use two hook events that arrived in version 2.1.251, named `PreModelSwitch` and `PostModelSwitch`. For hooks that run when a session resumes, that release supplied more data as well. How stale the session is and what re-caching is estimated to cost are both passed to `SessionStart` resume hooks from 2.1.251 on.